The Config page at the tenant level of the Claude for Government admin portal lets a tenant administrator set tenant-wide defaults for product behavior. These defaults cover the tenant as a whole, which includes every organization in it. The administrator opens the page through **Settings > Config** in the portal's tenant view. A setting can also be locked on the same page when organizations shouldn't be able to change it.